**My understanding is that Phoenix by HG Insights covers company spending as well as which technologies a company uses. Is that right?**

Yes. The Claude marketplace listing for Phoenix by HG Insights says that users can query detailed data on three things: what technologies companies use, their spending patterns and their firmographic profiles, meaning descriptive profiles of the companies themselves. Spending is therefore part of the stated scope, alongside technology use. The plugin's tool list reflects this, since it includes `company_spend` and `company_cloud_spend` as well as `company_technographic` and `company_firmographic`.